**Q: We send `thinking` of type `between_tools`. What happens when a refusal moves the request to a fallback model and the entry has no thinking config?**

With the `server-side-fallback-2026-07-01` beta header on the Claude Messages API, a `fallbacks` entry that leaves out `thinking` uses the request's `thinking` when the fallback model supports that thinking `type`.

```json
{
  "thinking": {"type": "between_tools"},
  "fallbacks": [{"model": "<substitute model>"}]
}
```

For this request, a fallback model that supports `between_tools` uses it. If the model doesn't, the attempt uses `disabled`, provided the model supports `disabled`. Failing that, the attempt uses the thinking `type` that the fallback model uses when a request leaves out `thinking`.